A developer on a university library's IT team is writing a tool that searches user accounts, and she wants one-letter searches and oversized result requests rejected before they reach the API. The complete example in Anthropic's mcp-builder Python guide (anthropics/skills repository) handles this in a Pydantic input model, a class whose fields carry their own constraints:

```python
class UserSearchInput(BaseModel):
    model_config = ConfigDict(
        str_strip_whitespace=True,
        validate_assignment=True
    )

    query: str = Field(..., description="Search string to match against names/emails", min_length=2, max_length=200)
    limit: Optional[int] = Field(default=20, description="Maximum results to return", ge=1, le=100)
    offset: Optional[int] = Field(default=0, description="Number of results to skip for pagination", ge=0)
    response_format: ResponseFormat = Field(default=ResponseFormat.MARKDOWN, description="Output format")
```

The `query` is required and must be 2 to 200 characters long. `limit` defaults to 20 within a range of 1 to 100, `offset` defaults to 0 and cannot be negative, and output defaults to Markdown. The configuration strips whitespace from strings and validates on assignment.